**Where does the Java MCP weather server get its data, and how is the HTTP client set up?**

The data comes from the National Weather Service API at `https://api.weather.gov`. In the Spring AI-based Java Model Context Protocol (MCP) weather tutorial, the `WeatherService` class queries it through a `RestClient` that is built in the constructor:

```java
private final RestClient restClient;

public WeatherService() {
    this.restClient = RestClient.builder()
        .baseUrl("https://api.weather.gov")
        .defaultHeader("Accept", "application/geo+json")
        .defaultHeader("User-Agent", "WeatherApiClient/1.0 (your@email.com)")
        .build();
}
```

The builder sets the base URL and two default headers. `Accept` is `application/geo+json`, and `User-Agent` is `WeatherApiClient/1.0 (your@email.com)`. The service's forecast and alerts tools live in the same class.